**Sorting runs into not started, running, idle and ended**

Classifying workflow runs in Claude Managed Agents (beta) takes four kinds of session event. Each run is an execution of a program the agent wrote to coordinate other agents. Treat a run that lacks any status event as not yet started. Treat "running" with some caution if the session was interrupted, since a run paused by then can still show that way. The event types to collect are `workflow_run.created`, `workflow_run.status_running`, `workflow_run.status_idle`, and `workflow_run.status_ended`.